"Scheduled Repository Maintenance" is a solution in the Claude Code Action guide `docs/solutions.md` for regular automated maintenance tasks. Its workflow has two triggers. A `schedule:` entry with the cron expression `"0 0 * * 0"` runs it every Sunday at midnight, and `workflow_dispatch:` lets someone start it by hand. The expected output is a weekly maintenance report filed as a GitHub issue.

```yaml
name: Weekly Maintenance
on:
  schedule:
    - cron: "0 0 * * 0" # Every Sunday at midnight
  workflow_dispatch: # Manual trigger option
```